**Q: I've built client reports for years, and I gather Anthropic's client-report skill lays out the numbers before the market commentary. Is that the order?**

That is correct. The client-report skill, in the meeting-prep-agent plugin of the anthropics/financial-services repository, follows an eight-step workflow:

1. Report parameters
2. Performance summary
3. Allocation overview
4. Holdings detail
5. Market commentary
6. Activity summary
7. Planning notes
8. Output

Performance, allocation and holdings occupy steps two through four, so market commentary arrives fifth. After it come the summary of the period's activity and the notes on the client's financial plan, and the workflow ends with producing the report files.